**Getting a plugin option into a hook script without a shell re-parsing it**

A Claude Code plugin hook can receive a plugin option's value in two ways that avoid the shell-form refusal. The script can pick the value up from its environment, where it is available as `$CLAUDE_PLUGIN_OPTION_<KEY>`, and the command then needs no `${user_config.*}` reference. Or the hook can pass the value as one whole argument, bypassing the shell, by listing it in an `args` array:

```text
{"command": "<executable>", "args": ["${user_config.KEY}", ...]}
```

A hook written with that array runs in what Claude Code calls exec form.